Paolo founded a small online business, and this week he is adding a new item to his catalog and signing a new buyer. Both need to appear in Anrok, where he keeps his tax data, and he asks which parts of that Claude can handle once it is connected.

The Anrok plugin in the Claude marketplace has tools for each. Its customer tools are `create_customer`, `get_customer` and `list_customers`. Its product tools are `create_product`, `get_product`, `list_products`, `list_product_id_mappings` and `list_product_tax_categories`.

Customers and products share a pattern of create, get and list, so Paolo's buyer corresponds to `create_customer` and his item to `create_product`. Products have two further list tools, one for product ID mappings and one for product tax categories. They relate to an action that the plugin's listing describes, which is to "map a new product to the right tax category."